For one wrapper covering both iOS and Android, the Meeting SDK skill of the partner-built Zoom plugin for Claude points to the React Native SDK. For a desktop wrapper offering module controllers and raw data, it points to the Electron SDK. For C++/Blueprint work, it points to the Unreal Engine wrapper, whose reference map carries version-lag notes. The skill making these Zoom Meeting SDK recommendations is named `build-zoom-meeting-sdk-app`.